**I run Claude Code locally and have never set up Remote Control. I assumed it's mandatory for getting that work into a project. True?**

It isn't. Remote Control is how a session on your own machine gets the **Continue in project** option, but there is a manual path. Use it when the session shows no **Move to project** option and either of these applies: you don't use Remote Control, or **Require trusted devices** is on for your account.

Create a project or open an existing one (Projects, Claude's coordinating conversations with parallel threads, are in public beta). Then describe the session's work in the project conversation, or push the session's branch, add its repository to the project, and tell Claude which branch it is.